A production application that follows the Claude Cookbook's instant compaction pattern would write its conversation summary to a file such as `session_memory.md`. The Python demo in the "Session memory compaction" recipe takes a simpler route and stores the compacted conversation in memory on the session object. In the `InstantCompactingChatSession` class, that in-memory storage is the attribute `self.session_memory`, whose value also tells `chat()` whether a background job is the first one:

```python
background_status = "initializing" if self.session_memory is None else "updating"
```